**I searched for a "claude" gem and I'm not sure which package is right. What do I install, and will my editor get type information?**

The gem for calling the Claude API from Ruby is named `anthropic`. Bundler adds it to your application's `Gemfile` with one command:

```bash
bundle add anthropic
```

Check your interpreter first, because the Anthropic Ruby SDK needs Ruby 3.2.0 or higher. As for type information, the gem comes with comprehensive types and docstrings in three formats: YARD, RBS, and RBI. Sorbet types are part of what it ships, so a Sorbet project has type definitions for the library as well.